**Extra load-test sessions on an mcpdo connection**

`--load-connections`, `--load-churn` and `--load-subscribers`, when passed to `mcpdo tools/call --load`, open their additional sessions inside the MCP Inspector daemon. They draw on the connection's stored settings and stored credentials only, so connect before running. The first session is always the connection's own client; the extras are absent from `connections/list` and close at the end of the run. If a running `resources/subscribe` stream already subscribes the connection to the `--load-subscribe` resource, it is listened on during the run and remains subscribed afterward.